The unified Claude experience, which combines chat and Cowork and appears on Team plans as Chat and Cowork unified, lets work move across devices. A task started on the web can be picked up on desktop or mobile. Access to a user's own machine is optional. Users who want Claude to work with local folders and applications can link their computers through Claude Desktop.